A solar-panel installer wants its quote-explainer chatbot on a Claude model that Anthropic fully stands behind. Its developer opens the model status table on Anthropic's model deprecations page, sees a date beside every current model, and worries that they are all on the way out.

The state to look for is **Active**, which means fully supported and recommended for use. Anthropic advises moving workloads to Active models to maintain the highest level of support and reliability.

Active rows have a recognizable pattern. The Deprecated column reads "N/A", and the tentative retirement date begins with "Not sooner than". The row for `claude-sonnet-5-5`, for instance, reads Active, N/A, "Not sooner than September 28, 2027". That wording gives the earliest retirement date. The table's dates cover Anthropic-operated platforms; partner-operated platforms set their own schedules.